**Q: I'm new to the Claude API. Where do the tracing settings live in the Anthropic Python SDK? I can't tell what I'm supposed to hand to the client.**

Look at the `open_telemetry` argument of the `Anthropic(...)` constructor, which controls the SDK's OpenTelemetry behavior. It accepts either a dict or the value `False`. The dict takes keys such as `tracer_provider` (the OpenTelemetry provider that this client should use), `traces` (a nested dict that holds `content_mode`) and `conversation_id`. Passing `False` turns spans off for that client.

```python
from anthropic import Anthropic
from opentelemetry.sdk.trace import TracerProvider

provider = TracerProvider()

client = Anthropic(
    open_telemetry={"tracer_provider": provider, "traces": {"content_mode": "content"}}
)
quiet_client = Anthropic(open_telemetry=False)
```